A code reviewer at a veterinary scheduling startup pauses on a pull request. The script makes an Admin API call for a storage object, and the author named the result `s3_bucket`. The reviewer asks whether Anthropic's API is now creating cloud resources for them.

It isn't, and the variable name is misleading. The script is setting up customer-owned storage, the Enterprise Frontier Safeguards feature (in beta) that keeps a workspace's Sealed Safety Data in a bucket in the startup's cloud account. The Admin API's object here is called an External Storage, and it is Anthropic's record of the bucket. It is not the bucket itself.

So two separate things exist. The Amazon S3 bucket is created by the startup in its own account. The External Storage is the entry on Anthropic's side that stands for it. A name like `external_storage` would describe the variable correctly.